**Q: I handed Claude Duet several jobs and lost track of them. One also seems to have been marked finished when it wasn't. How do I see what's going on and fix that?**

Open the Tasks tab, one of the tabs at the bottom of the Claude Duet (research preview) phone app. It shows what Claude Duet is working on, and it highlights the tasks that need your input, so you can tell which ones are waiting on you.

The job that was marked finished may have been closed by Claude Duet itself. When it can see that a task is over, it can close that task for you. If it closed one too soon, you can reopen it.